**Timeline: Hooks, Slash Commands and Permissions in Claude Code, 1.0.54 to 1.0.85**

Hooks in Claude Code run commands at named events, such as the start of a session. This timeline follows them through the changelog, alongside changes to slash commands and to permission prompts.

- **1.0.54:** The UserPromptSubmit hook was added, and hook inputs began to include the current working directory. The same release added `argument-hint` to the frontmatter of custom slash commands.
- **1.0.57:** Slash commands gained support for specifying a model.
- **1.0.58:** Hook commands received the `CLAUDE_PROJECT_DIR` environment variable.
- **1.0.59:** PermissionDecision was exposed to hooks, including the value "ask". UserPromptSubmit started to support `additionalContext` in its advanced JSON output.
- **1.0.62:** The SessionStart hook arrived for new session initialization.
- **1.0.64:** Hook JSON output gained a `systemMessage` field for displaying warnings and context.
- **1.0.68:** A `disableAllHooks` setting was added.
- **1.0.70:** Slash command arguments began to accept @-mentions.
- **1.0.72:** Ask permissions appeared. Through `/permissions`, a user could have Claude Code always ask for confirmation before using specific tools.
- **1.0.85:** The SessionEnd hook was introduced.

Three hook events were added over this span, in the order UserPromptSubmit, SessionStart and SessionEnd. The idea of asking shows up twice: hooks were given access to PermissionDecision, "ask" included, in 1.0.59, and users got the `/permissions` route to mandatory confirmation in 1.0.72.